**atlasFindings can update a finding in eSentire Atlas, not just read it, right?**

Yes, judging by its tool list. The atlasFindings plugin on the Claude marketplace includes `update_finding` alongside the two retrieval tools for findings, `get_finding` and `list_findings`. Those three are the finding tools among the plugin's 19. The plugin also has a separate `get_signal_data` tool, whose name points to signal data. Investigating findings is the first activity named in the plugin's description of what it does across an eSentire Atlas environment.